**Q: I assumed a repo mounted in a Claude Managed Agents deployment always comes in on `main`. I need a release branch for one job and an exact commit for another.**

It isn't tied to `main`. With no `checkout` field, a `github_repository` resource uses the repository's default branch, whatever that is called. To choose something else in the beta `POST /v1/deployments` request, add the optional `checkout` object in one of two forms. For a branch:

```json
"checkout": {"type": "branch", "name": "release"}
```

For a specific commit:

```json
"checkout": {"type": "commit", "sha": "9fceb02d0ae598e95dc970b74767f19372d61af8"}
```

Give `sha` the full commit SHA. The field accepts only hexadecimal characters and must be 7 to 64 characters long. Branch names can run from 1 to 255 characters.